# Decision Guide: How Should a Claude for Office Bootstrap Endpoint Authenticate Callers?

The Claude for Office add-in fetches per-user configuration with `GET <bootstrap_url>`, calling an admin-hosted endpoint at exactly the configured URL. It always includes `X-Claude-User-Agent: claude-<app>/<version>`. What it sends for identity depends on two manifest settings, `entra_sso` and `entra_scope`. The guidance here is from the `bootstrap` command of Anthropic's claude-for-msft-365-install plugin.

**Is `entra_sso=1` left out of the manifest?** Then the request has no `Authorization` header and is anonymous as far as the add-in is concerned. The plugin considers that fine on one condition: the endpoint sits behind network isolation, mTLS or some other auth layer invisible to the add-in.

**Is `entra_sso=1` set, without `entra_scope`?** The add-in adds `Authorization: Bearer <entra_token>`, an Entra JWT that the endpoint must validate before trusting it, including its audience, issuer, expiry and signature.

**Is `entra_scope` also set?** The Bearer becomes an access token instead of an ID token, and two checks differ. The `aud` claim must match the API's Application ID URI, in the form `api://<guid>`, and the client GUID is the wrong value to compare against. The `scp` claim must contain the scopes the administrator defined, and it is space-delimited when `entra_scope` lists more than one. Handling of `iss`, `exp`, `oid` and the signature stays as it was.

**Which code verifies the signature?** In either token case, verification relies on Microsoft's JWKS (its published signing keys) at `https://login.microsoftonline.com/<TENANT_ID>/discovery/v2.0/keys`. The choice follows the handler's platform: `jose` for Node, `PyJWT` + `cryptography` for Python, `Microsoft.IdentityModel.Tokens` for .NET. The plugin advises against writing the verification by hand, on the grounds that security bugs tend to live there.